**What actually triggers "This attestation may have a comment that couldn't be loaded"?**

*A reload fixed it for me once. This time it hasn't, and I'd like to understand the difference.*

The Security posture page in claude.ai shows this message for more than one reason. In one case, the page failed to load comments for you specifically. Reloading can make the message disappear, and another member might open the page without seeing it.

In the other case, a single stored comment cannot be loaded. Because the page fetches all of your organization's comments together, that one failure puts the message in front of every member. Reloading might not fix it, and the page gives no indication of which comment is responsible.